A pull request for a wedding-seating planner adds two values to a committed config file, both copied from the Claude Console for logging couples in with their Claude accounts. The reviewer wonders whether either one is safe there.

The two values differ. The client ID identifies the OAuth app for signing in with Claude (a Beta Service). It is public and can be found on the app's page in the Console.

The client secret is the credential of a confidential client, an app with a back end. It comes from clicking **Create client secret** on the **Client authentication** tab and following the prompts. The Console displays it a single time, so it has to be copied at that moment. It belongs on the back end and must stay out of source code, so the reviewer should ask for that line to be removed.